**`Bearer` and `Sentry-Bearer` compared**

An authorization scheme is the word that precedes the token in an `Authorization` header. The README of the Sentry triage quickstart for Claude Managed Agents (`managed-agents/sentry` in anthropics/claude-quickstarts) explains that Sentry's hosted MCP server, `mcp.sentry.dev`, reads two schemes differently.

| | `Bearer` | `Sentry-Bearer` |
|---|---|---|
| Token | Minted by the server's own OAuth flow | Issued by the organization: an org auth token or an internal integration token |
| Tied to a user | Yes, the user who approved it | No tie to a user's session |
| Sent by the Managed Agents vault | Always | Not possible |

A `Bearer` token on that server inherits the approving user's standing in the organization, including SSO link, 2FA and membership. An organization with enforced SSO or a similar identity policy can therefore reject it on every API call. For unattended automation in such organizations the standard answer is an organization-issued token, which the hosted server accepts only as `Authorization: Sentry-Bearer <token>`. The name is fixed for `mcp.sentry.dev` and identical for every organization; no org configures it.

The vault presents both `mcp_oauth` and `static_bearer` credentials as `Authorization: Bearer <token>`, and neither type has a field for another scheme. Any MCP server that uses a non-`Bearer` scheme for pre-issued tokens meets the same gap.

Sentry's REST API differs from the MCP server in accepting `Bearer` for org auth tokens. The quickstart's previous revision used it, running `sentry-cli` in the sandbox with an `environment_variable` vault credential instead of MCP. That revision works for scheduled triage in these organizations:

```bash
git show 97c825e:managed-agents/sentry/README.md
```